"Open Claude", the shortcut that launches Claude for iOS, has a specific position on the iOS Lock Screen: one of the two circular slots at the bottom. During Lock Screen customization, the user clicks an empty area on either slot and then scrolls to add the shortcut. Both slots are valid choices. This placement is available on iOS 18 and above.